**Who actually runs the query**

Grace described a stock-check tool to Claude for her bakery's ordering script and expected Claude to query her database. The response contained only a request to use the tool, and the database saw no query.

That is the division of work in an agent loop on the Claude API, the pattern where code calls Claude repeatedly until a task is done. The developer owns the loop and the tools, and Claude owns the reasoning. Claude requests a tool she defined, and her code executes it and sends back the result.

She needs a function that maps the tool name to real work. In Python:

```python
def run_tool(name, tool_input):
    if name == "check_stock":
        return f"Stock for {tool_input['item']}: 12 bags"
    raise ValueError(f"Unknown tool: {name}")
```

This version is hardcoded. In the real app, it would hit her database or an API.